**On macOS 27.3, Claude Desktop's computer use clicks and types unreliably. I picked "Choose Apps" in System Settings because it seemed tidier. Was that wrong?**

That choice explains it: with **Choose Apps**, Claude can't click or type reliably. Computer use, the Claude Desktop feature that controls your screen, needs the Accessibility permission. On macOS 27.3 or later you allow it this way:

1. Open **System Settings > Privacy & Security > System & App Protection Override**.
2. Remove Claude if it's already in the list, so you can pick its access again.
3. Click **+** and add Claude.
4. Click **Override System Protections**.

Be aware that this option lets the Claude app control your whole Mac. Screen Recording is a separate permission that computer use also needs.